Amateur astronomers open an observing-night planner at dusk, and its developer wants the opening query answered without the delay of loading a large sky catalog. Since the loading call produces no answer, the developer plans to leave out the reasoning options to keep it minimal.

They belong in the call. On the Claude API, the loading call is a prompt cache pre-warm: `max_tokens: 0` writes the cache and returns empty content. The planner's real requests use adaptive thinking (`thinking` set to `{"type": "adaptive"}`) with an effort level. Both settings are rendered into the prompt, so the pre-warm should repeat the same `thinking` and `effort` values for the warmed entry to match. The values below are examples; copy whatever the real requests send.

```python
# Python SDK
client.messages.create(
    model="claude-opus-5-6",
    max_tokens=0,
    thinking={"type": "adaptive"},
    output_config={"effort": "high"},
    system=[{
        "type": "text",
        "text": SKY_CATALOG_PROMPT,
        "cache_control": {"type": "ephemeral"},
    }],
    messages=[{"role": "user", "content": "warmup"}],
)
```